For domain work in the GoDaddy plugin for Claude, where the listing says a user can start with a business idea and see available domains, two tools carry "domain" in their names. One name refers to checking availability and the other to suggestions. Their exact identifiers in the Claude marketplace listing are `check_domain_availability` and `suggest_domains`.